**Since mount_path ends up under the uploads folder anyway, should I write it relative, like "data.csv"?**

Write it with a leading slash. In Claude Managed Agents (beta), the `mount_path` of a mounted file should be an absolute path that starts with `/`, even though the platform roots it under `/mnt/session/uploads/`. A Python SDK resource entry for an uploaded `file` looks like this:

```python
{
    "type": "file",
    "file_id": file.id,
    "mount_path": "/data.csv",
}
```

That value puts the file at `/mnt/session/uploads/data.csv` in the sandbox. Nested paths follow the same form, so use `/src/main.py` in place of `src/main.py`. You don't need to type the uploads prefix yourself in order to make the path absolute.